**Q: If I set a permission mode in the Claude Agent SDK and also have allow and deny rules, does the mode simply replace the rules?**

No. The SDK evaluates the active permission mode together with your allow and deny rules, and it does so in a fixed order. The mode is one input to the decision, and your rules are others.

A permission mode controls how much human oversight you want over the agent. You set it with `permission_mode` on `ClaudeAgentOptions` in Python, or with `permissionMode` on the `options` object passed to `query` in TypeScript. One example is `acceptEdits`, which auto-approves file edits. When you work out what an agent may do, read the mode and the allow and deny rules together.